**Comparison: the three money fields of `anthropic_beta_effective_spend_limits`**

Rows in the `items` list of `anthropic_beta_effective_spend_limits`, a data source in the public beta Anthropic Terraform provider, contain three fields that hold money. All three are non-negative decimal strings in a currency's minor unit, which is cents for USD.

| Field | Meaning | Format |
|---|---|---|
| `amount` | Effective limit for the row's period | Integer decimal string, or `null` |
| `period_to_date_spend` | The member's spend so far in the current period | Up to three decimal places, e.g. `"12050.5"` |
| `auto_raise.reverts_to.amount.amount` | Per-user limit the member had before an automatic raise | Integer decimal string |

The two limit fields hold whole minor units. Only spend can be fractional, because metered usage is not rounded to whole cents.

The unit of `amount` and `period_to_date_spend` comes from the row's `currency`, the ISO 4217 code of the organization's billing currency. Both are reported for the row's `period`, which is "daily", "monthly" or "weekly". The pre-raise figure is in the minor unit of the limit's `currency`.

Missing information looks different in each field. When `amount` is `null`, no limit applies for that row's period, although another period may still cap the member because periods resolve independently. When the spend reading is temporarily unavailable, `period_to_date_spend` reads as `"0"`. The pre-raise figure belongs to the `amount` variant of `reverts_to`, where reverting the raise restores the earlier per-user limit. The other variant, `inherited`, carries no figure: the revert removes the limit and an inherited one applies again.